**Q: Endpoints for the hosted MCP servers in Claude for Healthcare?**

The Claude for Healthcare plugin (GitHub repository anthropics/healthcare) references five hosted MCP (Model Context Protocol) servers, at these URLs:

- CMS Coverage: https://hcls.mcp.claude.com/cms_coverage/mcp
- ICD10 Codes: https://hcls.mcp.claude.com/icd10_codes/mcp
- NPI Registry: https://hcls.mcp.claude.com/npi_registry/mcp
- Clinical Trials: https://hcls.mcp.claude.com/clinical_trials/mcp
- PubMed: https://pubmed.mcp.claude.com/mcp

Four of them share the host hcls.mcp.claude.com and differ by path. PubMed is the exception, with its own host, pubmed.mcp.claude.com. All five are hosted, require no setup, and are referenced from the plugin's `.mcp.json` file.